# Questions Before Shipping a Claude Agent That Thinks and Calls Tools

**Where is thinking with tool use available?**
The feature has stable status on the Claude API, Claude Platform on AWS, Microsoft Foundry, Amazon Bedrock and its bedrock-runtime variant, and Claude Models on Google Cloud in both the Anthropic managed and Google managed forms.

**Does it qualify for zero data retention?**
It is ZDR eligible, and restrictions apply to Covered Models.

**Which models always put reasoning between tool calls into thinking blocks?**
Claude Opus 4.7, 4.8, 5, 5.5, and 5.6 do, along with Claude Sonnet 5.5 and 5.6, Claude Fable 5, 5.1, and 5.2, Claude Mythos 5, 5.1, and 5.2, and Claude Mythos Preview.

**Can the agent trim thinking blocks before returning a tool result?**
It should send them unchanged. Altering, rearranging, or removing part of a run of thinking blocks brings a 400 error. Removing only the `redacted_thinking` blocks makes the turn incomplete, which can also bring a 400 error. Deleting every thinking block costs Claude that reasoning, even in cases where the request succeeds.

**Can a user-facing toggle change `thinking` while a tool is running?**
Hold the change until Claude has given its full response, because one assistant turn uses one thinking setting. A switch between a call and its result raises no error. Instead, that request is served with thinking off, the API can strip thinking blocks that would invalidate the turn, and cached messages miss. Looking for `thinking` blocks in the response shows whether Claude thought.